**Why the caller is not the untrusted party**

When a local user starts a program that runs under that user's own uid, nothing separates the caller from the process in terms of privilege. The untrusted party is the author of the file being opened. Following this reasoning, the sample refined threat model for the `canary` demo CLI puts its trust boundary between file content and parser. The model was produced by claude-opus-4-7 with the Claude Agent SDK for Python and is shown in the Claude Cookbook's vulnerability detection agent recipe, dated April 22, 2026.